Two exact git commands and four file tools make up the allowed set for Claude Code in the sample pull request review workflow for `anthropics/claude-code-base-action`. Other examples in the Claude Code Base Action README use the broader pattern `Bash(git:*)`, while the review step spells out `Bash(git diff --name-only HEAD~1)` and `Bash(git diff HEAD~1)` and adds `Read`, `Glob`, `Grep` and `Write`. The flag that carries this list, inside the `claude_args` input, is `--allowedTools`:

```
--allowedTools "Bash(git diff --name-only HEAD~1),Bash(git diff HEAD~1),Read,Glob,Grep,Write"
```